Keyword lists for thousands of images are piling up in the sessions of a stock photo site's tagging agent. The agent has started mislabeling pictures, and the developer wants to halt it, reasoning that the quiet sessions won't be touched because nothing is running in them.

That reasoning fails on a self-hosted Claude Managed Agents server. Pausing an agent ends the sandboxes of its sessions, and idle sessions are included. A sandbox is the container or pod where a session's commands run. When a session has no `/workspace` volume, its files go with the sandbox, and unpausing doesn't bring back files outside such a volume, nor processes or logs.

For sessions without a volume, the developer needs to copy the keyword lists from the running container or pod before the pause, with a tool that doesn't follow symbolic links, such as `tar`.